Mei, a graduate student, is writing a C++ program that saves the unprocessed picture, shared screen and sound from her lab's Zoom sessions. Filling in the startup settings, she reaches three fields about how memory is handled for that data and wonders what to put in them.

For raw data in the Zoom Video SDK for Linux, the Zoom plugin's video-sdk/linux skill, in Anthropic's knowledge-work-plugins repository, says to always use heap memory mode. There is one field each for video, screen share and audio, and all three take the same value, `ZoomVideoSDKRawDataMemoryModeHeap`:

```cpp
ZoomVideoSDKInitParams init_params;
init_params.videoRawDataMemoryMode = ZoomVideoSDKRawDataMemoryModeHeap;
init_params.shareRawDataMemoryMode = ZoomVideoSDKRawDataMemoryModeHeap;
init_params.audioRawDataMemoryMode = ZoomVideoSDKRawDataMemoryModeHeap;
```

Mei sets these on `init_params` before passing it to `sdk->initialize(init_params)`. The skill counts heap memory mode among its five critical gotchas for Linux.